A request that archives a federation issuer (an external OIDC identity provider registered for workload identity federation) on the Claude API may carry a version string, an array of AnthropicBeta values, both, or neither, since each is optional. The version string goes in the `anthropic-version` header, as in `anthropic-version: 2026-10-21`, and the array goes in `anthropic-beta`. These headers belong to the beta Archive Federation Issuer endpoint at `POST /v1/organizations/federation_issuers/{federation_issuer_id}/archive`.